Consider a private key that may have been copied during a leak on a research preview MCP tunnel in claude.ai bearing the banner "This is a beta tunnel." Archiving the tunnel doesn't finish the work here, nor would it for an exposed cluster or host. If the sole concern had been an Owner's account, securing it and checking each tunnel would complete things. With a key, cluster, or host at risk, the required follow-up handles a possibly exposed Owner's account as well: respond to a compromised MCP tunnel.